A facilities company has Claude Opus 5 answer questions about dense building diagrams with tiny labels. When answers miss small details, the developer's instinct is to have the model think longer about the single full-size image, which raises spending.

Giving the model tools is the better investment. Claude Opus 5's vision performance is strongest when it has tools to iteratively analyze, crop, and visually verify its work, and for vision tasks tool use is a more cost-effective lever than thinking alone. In this product, the developer would supply a tool that crops a region of the diagram. Claude Opus 5 can then look closely at one area, read its labels, crop another, and check its answer against what it sees before replying.